**Whom to ask about Claude usage policies on a Team or Enterprise plan**

A User with questions about Claude usage policies in their organization should bring them to that organization's administrators. Control over Users' data stays with the customer organization, and Anthropic's part is limited to processing the data on the customer's behalf to provide the service, as their agreement sets out. This arrangement holds for the Team and Enterprise plans, together known as Claude for Work.